**`sensitivityLabels` on the local Microsoft 365 connector**

`sensitivityLabels` is a field inside the local Microsoft 365 connector's entry in Claude Desktop's `managedMcpServers` configuration. It lists Microsoft Purview sensitivity labels by GUID. When it is set, Claude is restricted from reaching files that carry those labels, even when the signed-in user can normally open them. Coverage is partial, because some file types and surfaces aren't checked, so the list should not replace an organization's own access controls. File checks start with Claude Desktop 2.37337.1.

```json
"sensitivityLabels": [
  { "labelId": "LABEL_GUID_1", "effect": "block" }
]
```